A head of customer experience notices that the two people who run his company's customer forum spend their mornings clicking from one reporting screen to another. Both have told him they would prefer to type a question and get an answer. He wants to know whether any Claude plugin was designed with their job in mind.

Gainsight (Customer Communities), in the Claude marketplace on claude.com, names that audience directly. The plugin is the Gainsight Community MCP, which connects a Gainsight Customer Community to Claude. Its listing describes it as "Purpose-built for community managers who'd rather ask their AI than navigate multiple dashboards."

By the listing's own account, then, the intended users are community managers, and the habit it replaces is moving among several dashboards. His two forum staff match that description in both their role and their stated preference.